All-day workshops produce enormous transcripts for a live note-taking companion on Opus 5.5. Its home-made remedy summarizes the morning, swaps the summary in for the original turns, and chops the oldest messages when space runs short.

Both moves are edits under preserved thinking, the Opus 5.5+ check that a replayed `thinking` block's `signature` still matches the conversation before it. Client-side compaction and truncation rewrite earlier turns, so the reasoning after the edit point is lost (`drop_block`) or the request fails (`error`).

The Claude API's own threshold compaction and context editing fit this need. They never count as edits, because the check compares the conversation as the client sent it, and these features run on the server side. The companion should remove its summarize-and-swap and chopping code, keep its transcript append-only, and let those API features manage the length.